**Q: Very limited time for year-end fundraising. Will Claude plan around my hours, or hand me a schedule I can't keep?**

Look at the example in Claude Academy's tutorial "Plan a year-end campaign with Claude." The operations lead in it has five hours a week for her nonprofit's year-end campaign and no marketing staff to share the work. Working in Claude Cowork, Claude builds a campaign plan that fits those five weekly hours. So in that walkthrough, the time she actually has is what the plan is sized to. Claude then goes on to draft the appeal for the campaign in her organization's voice.